**I turned off "Allow creating new API keys in default workspace," yet developers are still creating Claude keys in our staging workspace. Did the setting not save?**

What you're seeing matches what that setting does. **Allow creating new API keys in default workspace** controls only keys scoped to the default workspace, so keys scoped to staging aren't covered by it.

For a block across the whole organization, turn off the other setting, **Allow creating new API keys**. Both are on the Security page of the Claude Console (`platform.claude.com/settings/security`), and an organization admin is the one who turns them off. Use the default workspace setting when you want to stop new Developer API keys just in that workspace, and the organization-wide one when nobody should create new keys anywhere.